**Q: Uploading a plugin in Claude for Government and it's asking for a "Runs code" confirmation. All I added was a status line in `settings.json`. Bug?**

That is the intended behavior. Claude for Government release 2026.09.11.1 changed plugin uploads to ask for the Runs code confirmation when a plugin's `settings.json` sets anything other than its default agent or a `$schema` reference. A status line is one example of a setting that triggers the confirmation. Only those two kinds of entry are exempt from this rule, so a `settings.json` that contains anything beyond the default agent and a `$schema` reference brings up the confirmation when the plugin is uploaded.